**An `insert` call, field by field**

The `insert` command places text at a specific location in a file when Claude uses the text editor tool (`str_replace_based_edit_tool`, Claude Messages API). `command` must be `insert`, `path` is the file to modify, and `insert_text` is the text to add. `insert_line` gives the line number after which that text goes.

```json
{"command": "insert", "path": "primes.py", "insert_line": 18, "insert_text": "    # Check each candidate\n"}
```

Here the comment lands after line 18. A value of 0 targets the beginning of the file, which suits a module docstring.